An application on Claude Platform on AWS that calls both the Messages API and Managed Agents can intercept both kinds of SDK request, whichever model it uses. The status differs: available for Messages, beta for Managed Agents, where the agent's in-loop model calls stay out of view. The same holds on the Claude API and on Claude Models on Google Cloud (Anthropic managed). The feature that does the intercepting is Anthropic SDK middleware.